A Team or Enterprise user who starts a task with the "Cowork" option will find that Claude can't click, type, or navigate the screen in that task. The capability is called computer use, and on those two plans it is a beta that reaches organizations gradually. It functions in the new Claude experience, where chat and Claude Cowork are combined, after an owner turns it on. Pro, Max, and Ultra plans have computer use available.